A data engineer named Tomasz tries to upgrade Claude Code on his workstation. The terminal prints `Checking for updates` and then sits there. He runs the health check, `claude doctor`, and it freezes without printing anything. Inside a session, the System diagnostics part of `/status` is empty.

These three symptoms share one cause on Claude Code versions before v2.1.214. `claude update` and `claude doctor` scan shell configuration files such as `~/.zshrc` and `~/.bashrc` for an outdated `claude` alias. When one of those paths was a directory and not a file, both commands hung: `claude doctor` with no output at all, and `claude update` immediately after the `Checking for updates` line. The same directory left System diagnostics in `/status` blank.

Tomasz should look for a directory at one of the scanned paths, then move it aside or get onto v2.1.214 or later by rerunning the install script.